# Decision Guide: `account:master` or `billing:master`?

Two of Zoom's classic OAuth scopes (named permissions that an app requests) describe work on sub accounts. The classic scopes reference in the Zoom plugin of Anthropic's knowledge-work-plugins repository shows how their APIs divide.

**The task concerns the sub account itself.** Look at `account:master`, "View and manage sub accounts". The reference places creating, listing, getting details of and disassociating sub accounts here. The same scope lists updating the account owner, updating options, getting the account's managed and trusted domains, and uploading and deleting virtual background files.

**The task changes or inspects a plan.** Look at `billing:master`, "View and manage sub account's billing info", which is the only scope in the Billing category. It lists subscribing an account to a plan, subscribing a subaccount to an additional plan, updating or canceling base and additional plans, and getting account plan information.

**The task handles invoices or billing details.** These APIs also belong to `billing:master`: getting and updating billing information, listing billing invoices, getting invoice details, and downloading an invoice file, which has an original API and a v2 API. Generating, listing, downloading and deleting sub accounts' billing invoice reports fall under the same scope.

**The task needs plan usage or renewals.** Either scope lists these. "Get plan usage" and "List upcoming renewal accounts" are associated with `account:master` and also with `billing:master`, so the choice depends on which other APIs the app calls.